A proposal-drafting tool for a catering company already names its Skills inside the `container` parameter of its Claude API requests. Now the developer wants follow-up requests to reuse the same sandbox, and the parameter that normally takes the sandbox ID seems to be occupied.

Both fit in one object. The sandbox is the code execution container, and a manual tool-use loop sends the last `container.id` it received on every later request. With Skills, the parameter takes this form:

```python
container={"id": <id>, "skills": [...]}
```

Here `<id>` stands for the last `container.id` received, and `skills` holds the Skills list. This shape also applies when resuming a response with `stop_reason: "pause_turn"`, which the API returns when its server-side sampling loop reaches the iteration limit. Without the ID, that resumed turn runs in a new container and files written before the pause are gone.